**Rewriting an old codebase's biggest file overnight**

A harbor-logistics firm uses Claude Sonnet 5 to port legacy modules to a newer language. One enormous module would need about 200,000 tokens of output, more than one ordinary call can return. Nobody needs the result before morning.

On the synchronous Messages API, Claude Sonnet 5 is limited to 128K output tokens. The Message Batches API raises the ceiling to 300k output tokens when the request carries this beta header:

```
output-300k-2026-03-24
```

Both conditions apply: the job goes through the Message Batches API and includes the header, and the capability is in beta. The synchronous limit stays at 128K.

Batching also changes the bill. The Batch API takes 50% off Claude Sonnet 5's input and output prices, so 200,000 output tokens cost $1 instead of $2 at the $10 / MTok (per million tokens) base rate.